**Worked example: a Linked billing pushed authorization request in Python**

Linked billing (beta, Claude API) starts each customer approval with a pushed authorization request, a call that delivers the approval's details from your back end rather than through the browser. It is a JSON POST to `https://auth.claude.com/v1/oauth/par`. No Anthropic SDK covers `auth.claude.com`, so the example uses `httpx2`, the HTTP library that comes with the Anthropic Python SDK.

```python
import base64
import hashlib
import os
import secrets
from pathlib import Path

import httpx2

state = secrets.token_urlsafe(32)
code_verifier = secrets.token_urlsafe(64)
digest = hashlib.sha256(code_verifier.encode()).digest()
assertion_file = Path(os.environ["CLIENT_ASSERTION_FILE"])

response = httpx2.post(
    "https://auth.claude.com/v1/oauth/par",
    json={
        "response_type": "code",
        "client_id": "clid_01ABcDeFgHiJkLmNoPqRsTuV",
        "redirect_uri": "https://app.example.com/claude/billing/callback",
        "scope": "billing:attribution",
        "connection_type": "organization_shared",
        "connection_auth_target": "platform",
        "user_profile_id": "uprof_01HV9Z",
        "state": state,
        "code_challenge": base64.urlsafe_b64encode(digest).rstrip(b"=").decode(),
        "code_challenge_method": "S256",
        "client_assertion_type": "urn:ietf:params:oauth:client-assertion-type:jwt-bearer",
        "client_assertion": assertion_file.read_text().strip(),
    },
    timeout=10,
)
if not response.is_success:
    raise RuntimeError(f"Request failed: {response.status_code} {response.text}")

request_uri = response.json()["request_uri"]
```

The fields fall into groups. Your app identifies itself with `client_id`, `client_assertion_type`, and `client_assertion`, a JWT read here from the file that `CLIENT_ASSERTION_FILE` names. The customer is named by `user_profile_id`, the ID of the profile record that stands for them. `redirect_uri` is your registered redirect URI.

The PKCE code verifier is a random secret, and the request sends a challenge made from it: the SHA-256 digest, URL-safe base64 encoded with the trailing `=` removed, labeled `S256`. Two values mark the call as Linked billing: `organization_shared` for `connection_type` and `platform` for `connection_auth_target`. A successful response holds the `request_uri` that the browser redirect needs.